**`onMixedAudioRawDataReceived` and `onOneWayAudioRawDataReceived`**

These are the two raw audio callbacks implemented in `BotDelegate.cpp` in the Zoom plugin's Linux Video SDK example. `onMixedAudioRawDataReceived(AudioRawData*)` delivers mixed audio from all participants. `onOneWayAudioRawDataReceived(AudioRawData*, IZoomVideoSDKUser*)` delivers per-user audio along with the user it came from. The example's header marks raw audio handling as optional.

```cpp
void BotDelegate::onOneWayAudioRawDataReceived(AudioRawData* data_,
                                              IZoomVideoSDKUser* pUser) {
    // Process per-user audio
    // if (pUser) {
    //     printf("Audio from: %s\n", pUser->getUserName());
    // }
}
```